**Q: I figured Claude Code could only read my TRES settings and that changing them was out of reach. True?**

No. The TRES Finance plugin for Claude Code includes a skill named `tres-settings-management` that both views and modifies configuration. It works on two groups, Organization Settings and Platform Settings, and it reaches them via the TRES MCP GraphQL API.

The settings it handles include feature flags, balance diff, commit strategy, cost basis strategy, ERP, pricing and sync boundaries. It can also enable or disable platforms. That list is not exhaustive, since the skill covers other config as well.